A PHP admin page for a yoga-studio membership site prints one word beside each agent session. It worked until someone halted the billing-reminder agent, and now the page fails where it reads that word.

The shape of the field changed. While an agent is paused on a self-hosted Claude Managed Agents server, each of its sessions that hasn't ended returns `status` as an object like the agent's own status object, in place of the usual string. In C# and Go the field is named `Status`. The PHP SDK can throw an error when code reads it, and so can the C#, Java, Ruby and Rust SDKs.

The developer needs to handle that error during a pause. For a quick check, the Python SDK reads the field safely: loop over `client.beta.sessions.list(agent_id=agent.id, include_archived=True)` and print `session.status`.